The minimum cacheable prefix in Claude prompt caching, the length a prefix must reach to be stored, is not monotonic across model generations. A 3K-token prompt caches on Claude Opus 5, Opus 4.8 and Sonnet 4.6, but silently fails to cache on Opus 4.6 or Haiku 4.5, whose minimum is 4096 tokens. Claude Opus 5 halves the Opus 4.8 minimum from 1024 to 512 tokens. Prompts that used to be too short now create cache entries with no code change.